A museum audio-guide project builds a temporary Claude setup with Terraform for each demo. The cleanup job runs `terraform destroy` afterward, but it exits with an error where the developer expected a resource to be archived.

One cause to check is deletion protection in the Anthropic Terraform provider. Some resources have it, and it is enabled by default, so it applies even though the developer never asked for it. While the protection is on, `terraform destroy` stops with an error in place of its usual action, such as deleting or archiving the resource.

The resource's normal destroy behavior applies only when its protection is off. To see the arguments and attributes of the resource that blocked the job, the developer opens its reference page on the Terraform Registry at https://registry.terraform.io/providers/anthropics/anthropic/latest/docs, which lists all of the provider's resource types.